**Q: I'm reviewing a draft made with Anthropic's clinical-trial-protocol skill. Apart from the organ-specific tables, what general rules does it follow for pausing treatment, and how long can a pause last?**

The skill (anthropics/healthcare repository) includes general toxicity management guidelines in protocol Section 6.2. They hold the intervention in four cases: any Grade 4 toxicity, except specific exceptions such as lab abnormalities without clinical sequelae; Grade 3 toxicity that is symptomatic or clinically significant; specified organ toxicities at lower grades; and toxicity that supportive care cannot manage.

A standard hold lasts until the toxicity resolves to Grade ≤1 or baseline. The protocol must specify a maximum hold duration, with "Maximum 4 weeks" as the example. If the toxicity does not resolve within that maximum, the intervention is permanently discontinued.